Priya maintains a server that books meeting rooms. Halfway through a booking it asks the user which floor they want, and when the answer comes back her code reads it directly. One client sent back something oddly shaped and the handler crashed.

Her server uses the Model Context Protocol (MCP), specification version 2026-07-28, where a server asks for extra input through the Multi Round-Trip Requests (MRTR) pattern. The server answers with an `InputRequiredResult`, and the client retries the original request carrying its answers in an `InputResponses` object. MRTR's error handling rules say the server SHOULD check two things before acting on that retry: that the client's data is a valid `InputResponses` object, and that the information inside it can be parsed correctly. Priya adds both checks at the start of her `tools/call` handler, ahead of any booking logic.